**Whose usage goes on the customer's bill**

Customers who connect their Claude organization to your product should learn, before linking, what they will pay for. The answer to give them in your product is this: only the Claude usage that they and their users cause there. Usage with any other cause doesn't belong on their bill. This rule governs requests sent with `bill_to` set to `"user_profile"` in Linked billing, which is in beta on the Claude API.